**Q: Our build tool generates a Claude Code plugin into a scratch folder, and our marketplace entry runs a command that prints the path. I'd like to wipe that folder afterward. Will that break the plugin? And will every regeneration look like a new version?**

In `copy` mode, the default for a `command` plugin source, neither is a problem. Claude Code copies the printed directory into its plugin cache, so once the command has exited, your tool may delete or rewrite the folder.

The plugin version is derived from a hash of the copied files. A re-run that yields identical files therefore counts as up to date.

Copy mode does have a ceiling: the install or update fails if the directory is larger than 256 MiB or holds more than 20,000 entries.